A research librarian at a law firm is asked where to look for the detailed rules that put Europe's AI law into practice, and which countries to follow most closely. The AI Governance Currency Watch, a reference file in Anthropic's AI Governance plugin (anthropics/claude-for-legal), points to two kinds of source for EU AI Act implementation.

For implementing acts, it says to check EUR-Lex for the latest Commission implementing regulations on conformity assessment, standards and the AI Office. For national transposition, it names Germany, France, the Netherlands and Ireland as the most active as of May 2026 and says to check national DPA sites. The file lists EU AI Act implementation among the areas most likely to have moved, so the librarian should search those sites directly for current status.